A new insurance support ticket is easier to categorize when the model also sees labeled tickets that resemble it. Finding them takes a similarity search over a vector database in which the training examples are kept as embeddings. The retrieved matches serve as extra context for `claude-haiku-5-5` and raise classification accuracy. This technique is retrieval-augmented generation, or RAG, and it is the third of four steps in "Classification with Claude", the Claude Cookbook guide published on May 19, 2024.